**Q: How does a Python script in an Agent Skill declare that it needs BeautifulSoup, all in one file?**

Use PEP 723, the standard format for inline script metadata. The dependencies go in a TOML block written as comments inside `# ///` markers, as in this `scripts/extract.py`:

```python
# /// script
# dependencies = [
#   "beautifulsoup4",
# ]
# ///

from bs4 import BeautifulSoup

html = '<html><body><h1>Welcome</h1><p class="info">This is a test.</p></body></html>'
print(BeautifulSoup(html, "html.parser").select_one("p.info").get_text())
```

The recommended way to run it is with uv:

```bash
uv run scripts/extract.py
```

`uv run` creates an isolated environment, installs the declared dependencies and runs the script, so the skill needs no separate manifest file or install step for those dependencies. pipx supports PEP 723 too, through `pipx run scripts/extract.py`.